Fatima's Claude Code mod keeps a tally of incoming messages from other sessions. The numbers look odd: some messages she knows were sent never register, while one she hasn't yet approved is already counted.

Both results follow from when `session.receive`, the mod event for arriving messages, fires. It doesn't fire for a message that the session's inbound controls refuse on arrival, so those never reach her hook. A message held for her approval does reach the hook first, which means a mod can read a message the user hasn't approved yet.

To tell which messages were actually delivered, she can watch the hook's `next(e)` call, which passes the message on. It rejects when the message isn't delivered. Awaiting `next(e)` and adding to the tally only when it resolves leaves undelivered messages out of her count.